Claude Design offers three ways to refine a design, each suited to a different kind of change. Chat is best for broad or structural changes, new sections and anything that needs explanation or context. Inline comments, left by clicking a part of the canvas where the design appears, are best for targeted component-level changes such as fixing a button or adjusting spacing. Direct editing on the canvas, which means dragging, resizing and aligning elements, is best for quick visual and aesthetic changes.